**Cached skill files and discovery paths (MCP Skills extension)**

Filesystem-skill discovery paths are the locations where a host looks for skills stored as local files. Under the MCP Skills extension (`io.modelcontextprotocol/skills`), hosts MUST keep cached copies of MCP-served skill files out of those paths. Hosts also MUST preserve the MCP origin of the cached files. Both obligations continue to hold after a restart.